The `notifications` filter of a `subscriptions/listen` request controls what a Model Context Protocol (MCP) server may send on the resulting stream. In specification version 2026-07-28, each notification type is opt-in, and the server MUST NOT send a type that the client did not explicitly request in this filter. With the filter below, the server may deliver prompt list changes on that stream but not tool list or resource list changes.

```json
"notifications": { "promptsListChanged": true }
```